`action_urls` and `enrollment_url` are the two Claude endpoints that create a Verification Portal enrollment link, the URL an end customer opens to link their user profile to their Anthropic organization. The standard call is `POST /v1/user_profiles/{id}/action_urls`, with `action.type` set to `enroll_end_user` in the body. Claude Platform on AWS uses `POST /v1/user_profiles/{id}/enrollment_url` instead, which takes no body and needs the header `anthropic-beta: user-profiles-2026-08-18`. Either response includes `url` and `expires_at`.